A logistics company has about forty instruction folders that teach Claude its shipping workflows. When the customs paperwork folder broke last week, nobody knew who maintained it or which outside service it called. The platform lead spent two days asking around in chat.

These folders are Agent Skills on Claude Platform, and an organization running them at scale should maintain an internal registry. Each Skill gets an entry with five fields:

* **Purpose:** the workflow that the Skill supports
* **Owner:** the team or individual responsible for maintenance
* **Version:** the currently deployed version
* **Dependencies:** required MCP servers, packages, or external services
* **Evaluation status:** the last evaluation date and its results

With that record, the lead would have found the owner and the external dependency in one lookup. The company should also apply consistent naming conventions to Skills across all of its teams.